**Claude Desktop asks me to approve the same connector tool every single time, and the permission control is locked. Hovering says "Permission set by your admin". Can I approve it for good?**

Not while your administrator has that tool switched on. In a Claude for Government connector's **Tool policy**, a switched-on tool is available on Claude Desktop but needs approval each time Claude uses it. Members aren't offered a lasting approval, and the permission control is locked with the hover text you saw.

An administrator can take the rule off by removing the tool's row from the policy, after which your own choices decide and can include lasting approval. Tools with the **Widget tool** badge are an exception: when switched on, they're treated like unlisted tools.